# Three Zoom Credential Pairs Compared, and One Product That Needs None

The Zoom plugin for Claude, published under `partner-built/zoom-plugin` in the anthropics/knowledge-work-plugins GitHub repository, keeps a hub file of common Zoom environment variables. Three pairs of credentials in that hub have similar names but serve different products and come from different parts of Zoom Marketplace.

| Pair | Typical products | Location in Zoom Marketplace |
| --- | --- | --- |
| `ZOOM_CLIENT_ID`, `ZOOM_CLIENT_SECRET` | OAuth, REST API, Team Chat, WebSockets, RTMS (OAuth mode), Contact Center APIs | your app -> App Credentials |
| `ZOOM_SDK_KEY`, `ZOOM_SDK_SECRET` | Meeting SDK or SDK-based products | SDK app credentials |
| `ZOOM_VIDEO_SDK_KEY`, `ZOOM_VIDEO_SDK_SECRET` | Video SDK and UI Toolkit | Video SDK app credentials |

The client ID and client secret have the longest product list, with six entries. RTMS appears on that list with a condition attached, which is that it operates in OAuth mode.

The two SDK (software development kit) pairs differ by the word `VIDEO` in the variable name. Without it, the key and secret belong to the Meeting SDK or to SDK-based products. With it, they belong to the Video SDK and also to the UI Toolkit, so the hub sends a UI Toolkit project to the Video SDK app credentials.

The Zoom Probe SDK is a different case. According to a note in the hub, the Probe SDK's core diagnostics do not require Zoom OAuth or Marketplace credentials. That note is limited to the core diagnostics.